**For MCP Apps in Claude I assumed I'd need one library for my Node server and another for the front-end code. Which two packages are they?**

There is just one. The MCP Apps SDK, published on npm as `@modelcontextprotocol/ext-apps` and hosted on GitHub at `modelcontextprotocol/ext-apps`, contains both halves. (An MCP App is interactive UI that an MCP server renders inside a Claude conversation.)

The first half is a set of server helpers, such as `registerAppTool` and `registerAppResource`, that attach UI metadata to your tools and resources. The second half is a small browser client, `App`, which the UI itself loads so that it can talk to the host displaying it. Your JavaScript server imports the helpers, and your HTML loads the client.